A trade journalist is writing about how executives explain their choice of AI supplier, and he needs an on-record remark from someone who leads AI at a large Canadian company.

Jaime Tatis, Chief AI Officer at TELUS, made one in Anthropic's customer story about the company. Tatis said: "Our partnership with Anthropic has been invaluable. Their commitment to building reliable, ethical AI aligns perfectly with our vision for democratizing AI access while maintaining trust and safety." In the same remark Tatis pointed to results, saying that TELUS had transformed how 57,000 team members work in just a couple of years. The journalist can use the quotation as the executive's own view: the reason given is a match between Anthropic's approach and TELUS's aim of opening AI to everyone while keeping it trustworthy and safe.